To define which features a set of members can access, an organization on a Claude Enterprise plan builds a custom role. The work consists of naming the role, choosing its groups, and configuring four things: capabilities, admin permissions, connectors and models. It begins at Organization settings > Roles with "Add role" and ends with "Save role." The new role governs only members whose role is set to "Custom"; people with the User, Admin or Owner role keep getting permissions from those roles directly.